**Q: Claude made me a slide deck and a design that I really need. Will they survive the move to another computer?**

Don't count on the zip file for them. In Claude Desktop connected to Claude for Government, the export zip file leaves out the artifacts that Claude made. The only related data it carries is the output files that Claude built those artifacts from.

To keep a design or deck, export it first, while you still have the old computer. The move copies data without removing it from the old machine, so the artifacts remain there, and you should hold on to that computer until you've finished the move.